Where does the work go when Claude in Microsoft Foundry lacks a feature? For three features there is a defined answer. Falling back moves to the client, through the client-side fallback pattern, because Foundry does not support server-side fallback and its `fallbacks` parameter. Profile creation moves to the Claude API, because Foundry does not support the user profile endpoints (`/v1/user_profiles`). App creation moves to an organization on the first-party Claude API, which is the route for Signing in with Claude.